A developer at a travel company is building an automated assistant that books trips by calling many outside services in sequence. On long jobs she has to drop earlier steps and trim reference material to make room, and she worries the assistant will lose track of what it was doing.

Anthropic listed context-aware agents among the use cases for Claude Sonnet 4's 1M token context window, announced August 12, 2025. An agent is a program in which the model calls tools to carry out a multi-step task. According to Anthropic, developers can build agents that maintain context across hundreds of tool calls and multi-step workflows, and can include complete API documentation, tool definitions and interaction histories without losing coherence. Her booking assistant could carry its reference documents and its history together.